When `disableSideloadFlags` is unset or `false` in a local Claude Desktop Code session, Claude's Read, Grep, and Glob tools can read plugin install folders outside `allowedWorkspaceFolders` for three groups: plugins and skills that Claude Desktop delivers, plugins that users install from marketplaces, and plugins that the Claude Code managed settings on the device turn on. A session over SSH has its own rule: those tools can read the folders of plugins that Claude Desktop copies to the host. Write and Edit stay refused, and some plugins require a minimum Claude Desktop version for these reads.